**Q: Lots of our connector calls show as "unclassified." Did we break something in our setup?**

Not necessarily, since unclassified calls are common. In the Claude API's beta Get Connector Usage endpoint (`GET /v1/organizations/analytics/connectors`, Claude Enterprise plan, `read:analytics` scope), `unclassified_call_count` is the number of connector tool calls with no trusted read-only annotation. That annotation is optional in the MCP (Model Context Protocol) spec, so a tool may not carry it, and it is discarded when connector access controls are active. Treat the field as a coverage measure: compared with `read_call_count` and `write_call_count`, it shows how much of the day's classified activity the read/write split actually covers. It counts calls rather than users.